**Q: Do federated Claude API tokens get separate rate limits from API keys? Also, my exchange fails for one workspace even though I named it in the request.**

On limits: a token minted through Workload Identity Federation is scoped to one workspace, and it follows that workspace's rate limits and usage attribution, just as an API key does.

On the failure: check membership. The exchange fails if the service account, the non-human identity that the token acts as, isn't a member of the token's workspace. Every service account belongs to the organization's default workspace, but any other workspace needs the service account added as a member before an exchange for that workspace can succeed.